**Is `ANTHROPIC_SMALL_FAST_MODEL` still how you choose Claude Code's background model?**

*It's been in my `.zshrc` for ages and I was about to copy it into our onboarding notes.*

Leave it out of the notes. `ANTHROPIC_SMALL_FAST_MODEL`, which names the Haiku-class model for background tasks, is deprecated. Set the environment variable `ANTHROPIC_DEFAULT_HAIKU_MODEL` instead, because Claude Code uses the model ID in it for background functionality:

```bash
export ANTHROPIC_DEFAULT_HAIKU_MODEL="<haiku-model-id>"
claude
```

This variable has a second job. It is also the model ID that the `haiku` alias resolves to, so one value covers both the background work and what you get when you ask for `haiku`. Replacing the old `export` line in `~/.zshrc` with this one sets it for every session.